**Structured outputs in the Claude API**

Structured outputs is the Claude API feature that makes Claude's reply follow a JSON schema, which is a list of fields and their value types. The schema travels in the request's `output_config` parameter. How firm the result is depends on the model. With Claude Opus 5 (`claude-opus-5`), a finished reply follows the schema. On models later than Claude 5.5, the reply might not follow it. On any model the reply can also stop early, so an app checks `stop_reason` before it uses the JSON.